The **What's in it** area of a Claude Tag bundle is where GitHub repositories are added to the bundle, a set of repositories shared by the places it applies to. Click **Add** there and choose **Repository**. In the dialog, pick the **GitHub account** if more than one is linked, search for the repository, select it, and click **Add**. The dialog depends on a linked account: until one exists, it reads "Connect a GitHub account to your organization first."